**Debugging Resumable Messages with request IDs**

Request IDs are how an unexpected response gets reported to support when an application uses Resumable Messages, the beta Claude API feature (beta header `resumption-2026-10-08`) that continues an unfinished turn with a resumption token. The ID to send is the one that belongs to the response that looked wrong. Known failures have their own fixes: a 400 error with a `resumption_` code maps to a specific correction, and a resuming request that gets a 429 or 5xx error is sent again with the same token.